**The personal connector prompt in Slack**

The personal connector prompt is how Claude Tag asks permission to use the tools on a user's own claude.ai account. It appears in the Slack thread the first time a channel task calls for one of those connectors, and only that user can see it. The prompt offers three choices: **Allow**, **Allow with review** and **Don't allow**.